**Troubleshooting Claude traces from the Anthropic Python SDK**

These entries cover the OpenTelemetry spans that the Anthropic Python SDK emits for Messages API requests. Tracing is in beta, so check attribute names when you change SDK versions.

**The Claude span is not under my request handler's span.** The call has to run while your span is current. Wrap it, where `tracer` is your OpenTelemetry tracer and `client` is an `anthropic.Anthropic()` client:

```python
with tracer.start_as_current_span("answer_question"):
    reply = client.messages.create(
        model="claude-sonnet-5-5",
        max_tokens=200,
        messages=[{"role": "user", "content": "Why is the sky blue?"}],
    )
```

**My outer span has status UNSET.** This is harmless. Your code set no status, and backends count UNSET as success.

**Users report answers that stop mid-sentence.** Look at `anthropic.message.stop_reason`. A value of `max_tokens` identifies a truncated answer, and an alert on that value catches future cases.

**The span names two different models.** `gen_ai.response.model` differs from `gen_ai.request.model` when the request used an alias or when a fallback model served it. The remaining response attributes are `gen_ai.response.id`, which holds the `msg_` ID, the stop reason and `anthropic.response.service_tier`.

**Support asks which request failed.** Give them `anthropic.request.id`, which copies the `request-id` response header.

**I need to match the SDK span to Anthropic's server-side span.** Join on `anthropic.request.id`. The SERVER span is emitted for the Claude API only, not for Amazon Bedrock, Google Vertex AI or Microsoft Foundry, and it arrives through a destination registered in the Console.

**Several workspaces are mixed in one backend.** Split the traffic with `anthropic.workspace.id` and `anthropic.organization.id`.